The custom-connector skill in Anthropic's Claude for Manufacturing plugin delivers documents at the bottom three tiers of its access ladder. At Tier 5, the Zapier bridge, it writes a Zap specification (trigger, filter, action, field mapping, destination) and a cost estimate at the customer's volume, and the customer builds it in Zapier's UI. At Tier 6, screen-level automation (RPA), it writes a recommendation against it with specific reasons. At Tier 7, it writes a complete export specification (fields, types, format, cadence, naming, landing path), and the customer's IT builds the scheduled export.